`message.content` holds the blocks of a reply from `client.messages.create()` in the `anthropic` Python SDK. Its text blocks, those whose `type` is `"text"`, stand in for `completion.completion`, the field that Text Completions code read before version 1.x removed that interface. To rebuild a single string, filter on the block type and join the `text` values:

```python
text = "".join(b.text for b in message.content if b.type == "text")
```

The variable `text` can then go wherever the 0.x code used `completion.completion`.